The `browser_state` block, which reports tabs and side effects for the Claude API's browser use tool (`browser_toolset_20260801`), follows two placement rules in a batch of several calls made in one turn. Attach it to the result of the call during which the change occurred. Also give every successful result of `new_tab`, `switch_tab`, `close_tab` or `list_tabs` its own block, even if an earlier result in the turn already reported identical state.